**Q: Our Mac users get a Screen Recording prompt from Claude Desktop. How do I stop it, and does that block every screenshot?**

On a third-party (3P) deployment, turn off the boolean key `quickEntryScreenshotsEnabled`, available since version 3.6556.1. It governs whether macOS users can capture their screen or other apps' windows in Quick Entry. With it off, Quick Entry never requests Screen Recording access, and a window from another app that someone @-mentions in a chat arrives without its picture.

It doesn't block everything. Users can still paste in screenshots taken with the operating system's own tools, and pictures that Claude takes of its own content are unaffected. A local MCP server or a desktop extension can also still capture the screen; see `isLocalDevMcpEnabled` and `isDesktopExtensionEnabled` for those.